Ravi supports developers in three offices. Most environment variables for Claude Code are company-wide, but one differs by office. He has been copying the whole central list into each office's file, afraid one block would wipe out the other.

The copying is unnecessary. Claude Code merges `env` per variable across admin sources: remote settings, then MDM or OS-level policies, then managed settings files. Each variable comes from the highest-priority source that defines it, and lower sources fill in what higher ones leave unset.

Remote settings:

```json
{ "env": { "TEAM_NAME": "core" } }
```

Managed settings file:

```json
{ "env": { "TEAM_NAME": "local", "OFFICE": "porto" } }
```

The result is `TEAM_NAME=core` and `OFFICE=porto`. A few variables follow their own rules, so Ravi should check for per-key exceptions. The merge requires Claude Code v2.1.223 or later.